Because human attention is scarce, AI agents can be coached to conserve it by grouping their questions for one round of answers, restating the key context so a person catches up fast, and keeping down the number of items shown to each person at a time. An engineering leader at Anthropic gave his agents this coaching after they had grown more independent, according to "Building effective human-agent teams," the article Anthropic published on June 24, 2026.